Changing the model ID is not enough when the goal is to reproduce another Claude model's published DeepSearchQA or BrowseComp score on the Messages API. Published numbers come from the model's highest effort tier, and the token threshold for server-side compaction has to match as well. Both settings are looked up in the model card of the model under test. In the Claude Cookbook's Python agentic search harness, which follows the system-card configuration, they map to `effort` inside `output_config` and to the `trigger` value of the beta `compact_20260112` edit.